An independent analyst who left a large bank no longer has a professional data terminal and asks where peer figures can come from now. The initiating-coverage skill, in Anthropic's financial-services repository, names its data sources for peer financials in the Task 3 valuation workflow.

FactSet, CapitalIQ and Bloomberg are the preferred sources. Company 10-Ks and 10-Qs provide actuals, meaning reported results. Yahoo Finance and Seeking Alpha are listed for consensus estimates with a condition attached: "if pro tools unavailable".

For this analyst the condition holds, so reported results come from company filings and consensus estimates can come from Yahoo Finance or Seeking Alpha. A colleague who still has FactSet, CapitalIQ or Bloomberg would use those. The workflow's comparable companies table ends with a line that states its sources.